# Questions and Answers: Finding the Road Trip Planner Code

*The road trip planner is gone from `managed_agents/roadtrip_planner` in anthropics/claude-cookbooks. Where is it?*

This example app for Claude Managed Agents, Anthropic's hosted runtime for stateful, tool-using agents, now lives in the anthropics/claude-quickstarts repository. The path there is `managed-agents/roadtrip-planner`.

*Can I still read the code as it was before the move?*

Yes. Commit `a97b9a2` of claude-cookbooks holds the last version of the code that lived in that repository, in the directory `managed_agents/roadtrip_planner`. The full commit hash is `a97b9a2dc300635f0c26b5e05d0b54bbe0279ee5`.

*Is the code at that commit the current version?*

It is the final cookbook version. The version in claude-quickstarts is the one that came out of the move.

*Does claude-cookbooks still have anything on the features that the app showed?*

It does, in notebook form. The repository keeps its notebook demos, and two of them, `CMA_watch_subagents_live.ipynb` and `CMA_coordinate_specialist_team.ipynb`, cover the same `multiagent` and `event_deltas` features of Claude Managed Agents that the road trip planner uses.

*So how many places are there to look?*

There are three. The current app is in claude-quickstarts under `managed-agents/roadtrip-planner`. The old app is in claude-cookbooks at commit `a97b9a2`. The notebook treatment of `multiagent` and `event_deltas` is in the two claude-cookbooks notebooks named above.